**After `claude plugin install` in my shell I got a line about "userConfig options not yet set". Did I do something wrong, and what does it mean?**

Claude Code is telling you the plugin declares `userConfig` options that still have no value. The shell install doesn't prompt for them, so it can print this notice instead:

```text
N userConfig options not yet set — run /plugin configure <plugin>@<marketplace> in Claude Code, or pass --config KEY=VALUE.
```

`N` is the count of unset options. If any of the counted options is required, `(M required)` appears right after `not yet set`. Follow either suggestion in the message: run `/plugin configure` in a session, or pass `--config` flags on install. Once every option is set, the install output omits this line.